**Using the Microsoft 365 connector in Claude**

The Microsoft 365 connector, available on Free, Pro, Max, Ultra, Team, and Enterprise plans, responds to ordinary questions. You ask Claude something that depends on your Microsoft 365 data, such as "Summarize email conversations about the product launch," and Claude detects which tools it needs and retrieves the relevant content. Requests for action are phrased the same way, for example "Schedule a 30-minute sync with the design team next Tuesday." A prompt that names SharePoint or Teams needs a work or school account, since a personal Microsoft account doesn't include those services.